# Design note: how MCP Inspector load tests avoid flattering numbers

A load test can make a failing server look good. The MCP Inspector's `--load` mode, which calls a Model Context Protocol server repeatedly and summarizes the results, has four behaviors that guard against this.

**Fast failures don't count as speed.** If half the calls fail instantly, they would pull down a latency figure computed over everything. The thresholds `--load-max-p50`, `--load-max-p95` and `--load-max-p99` therefore judge successful calls only, and so does `--load-min-throughput`. When nothing succeeded, no latency exists to compare, and the check fails.

**Rounding doesn't hide errors.** The summary's `errorRate` is rounded, so `--load-max-error-rate` uses the exact share instead: `toolErrors` plus `errors`, over `requests`. A limit of `0` trips on a single failed call. For any threshold, a value exactly equal to the limit passes.

**A dead server doesn't flood the statistics.** After 50 consecutive thrown calls, or one full second of nothing but thrown calls, the run stops with a warning on stderr. The summary covers what completed and records `"stoppedEarly": { "reason": "consecutive_errors" }`. The exit code is unaffected by the stop. Tool errors are excluded from this count, since they show that the server is still answering.

**Queueing can be made visible.** This one is opt-in. With `--load-open-loop`, which needs `--load-rate` or `--load-step-by rate`, a slot (a scheduled call start) that arrives while every worker is busy waits for the next free worker. Timing begins at the scheduled start, so the wait is part of `latencyMs`. `--load-concurrency` remains the cap on calls in flight. Slots left waiting at the end of the window go into `droppedSlots`, and `"openLoop": true` marks the summary.